Client-side MCP helper support spans seven Anthropic SDKs: Python, TypeScript, C#, Go, Java, PHP and Ruby. In each, the helpers convert Model Context Protocol (MCP) tools, prompt messages and resources from your own MCP client into Claude API types. The Rust SDK has no such helpers. A Rust application can still give Claude a remote MCP server's tools by setting the `mcp_servers` API parameter of the beta MCP connector, with a matching `mcp_toolset` entry in `tools`.